Planning failure cases for an upload screener, a developer at a grocery delivery service asks what happens when the tag lookup on a Word document never completes.

With Inference hooks file checks (beta) on Claude Enterprise, the file frame sent to the AI security server then answers `not_checked` in `file.sensitivity_labels.type`. Anthropic either didn't read the Microsoft Purview sensitivity labels or the read didn't finish. Anthropic can skip a read, and a read can be slow or fail. Label reads are part of the beta, and while Anthropic pauses them, files that can hold a label give this answer. A file can also be built to make the read fail.

Both verdicts cost something. Denying `not_checked` blocks harmless files at times. Allowing it lets a labeled document through whenever a read is skipped or fails. The rule must state which it does.